Claude Consumption Units (CCUs) replace per-million-token pricing on the invoices for two products: Claude Platform on AWS, billed through AWS Marketplace, and Claude in Microsoft Foundry, billed through the Azure Marketplace. On either cloud, the bill carries a single CCU line item for Claude usage. The unit has no other role, because it is used solely for Marketplace Platform invoicing.